**Why an MCP client cannot ask a server for its event subscriptions**

A developer looking for a call that enumerates active event subscriptions on an MCP server will not find one in the Events extension (SEP-3415, created 2026-10-05 and now Final). The client is expected to know what it subscribed to by maintaining a registry itself. If server-side state needs restoring, a webhook client sends `events/subscribe` again, which is idempotent, while a poll or push client continues from the cursors it saved (opaque resume positions issued by the server). SEP-3415 calls this arrangement client-owned subscription state, and it applies to all three delivery modes.